Someone who wants to plan a survey, create it and then revise its pages and questions from within Claude needs tools for each of those steps. Planning and creation correspond to `generate_survey_plan` and `create_survey`, while `update_survey` and `add_page` cover changes to the survey. Questions are handled through `add_question`, `edit_question`, `delete_question` and `reorder_questions`. These survey-building tools come with the SurveyMonkey plugin in the Claude marketplace.